After Arjun upgraded his company's assistant client, calls to a vendor's older server began failing with his own "missing field" error. The newer servers work fine, and the vendor has no upgrade planned.

The missing field is `resultType`, which tells a client how to parse a result object. Servers that implement Model Context Protocol (MCP) version 2026-07-28 must include it, but servers implementing an earlier protocol version do not send it.

The 2026-07-28 schema sets a backward-compatibility rule for exactly this case: when a client receives a result from a server on an earlier protocol version, it MUST treat the absent `resultType` as `"complete"`. Rejecting the result is therefore the wrong behavior. Arjun removes the error for these servers and has his parser substitute `"complete"` whenever an older server's result arrives without the field.